**A reviewer flagged my design: I save the last cursor between runs and resume from it. Why is that a problem for Security posture activities?**

Resuming from a saved cursor only moves forward, and these activities don't always become queryable on time. The Compliance API Activity Feed usually has a 1-minute indexing lag, the delay before an activity becomes queryable. Any Security posture activity can take longer than that and surface with a `created_at` already in the past. Your saved cursor has passed that point, so the activity is never read. Advancing `created_at.gte` from run to run has the same blind spot.

Have every run re-read a fixed look-back window instead, with `created_at.gte` set to 4 hours ago, and drop any activity whose `id` you already stored.